**Skills and skill sharing under HIPAA readiness or regulated configurations**

Skills, which give Claude access to specialized knowledge and workflows, and skill sharing, which lets members pass skills to colleagues, are both off by default in Claude organizations with HIPAA readiness or other regulated configurations. An admin can enable them. This differs from Team plans and from Enterprise plans with no skills preference set, where the Skill sharing toggle is otherwise on by default.